**Q: Warehouse and purchasing: what can Claude do in AGRI?**

Through the agri-mcp.tcit.cl connector, listed in the Claude marketplace, Claude can handle both areas inside AGRI, the cloud farm-management platform. On the warehouse side, the listing says you can ask Claude to check stock and adjust inventory, and to issue goods receipts and consumption slips. On the purchasing side, Claude can raise and authorize purchase orders and invoices. A storekeeper might ask for a stock check followed by an inventory adjustment, while a buyer might ask for a purchase order to be raised. An AGRI account is required, and each action uses the connected user's permissions.